An investment committee member reads a valuation memo and works out that 82% of the company's total worth comes from years beyond the forecast. She wants to know whether that share should worry her.

The share she calculated is terminal value as a portion of enterprise value, which is the present value of projected cash flows plus the present value of the terminal value. The dcf-model skill in Anthropic's anthropics/financial-services GitHub repository gives Claude a sanity check for this in discounted cash flow models:

- Terminal value should represent 50-70% of enterprise value.
- Above 75%, the model may be over-reliant on terminal assumptions.
- Below 40%, the terminal assumptions should be checked for being too conservative.

At 82%, the memo is past the 75% mark, so by the skill's check it may lean too heavily on its terminal assumptions.